Some streamed Claude API requests have no use for individual events, because the C# program only reads the completed result. No `await foreach` loop is needed in that situation. A single awaited expression streams the request and hands back the `Message` that the SDK built, and the C# SDK method that does this is `Aggregate()`.

```csharp
var parameters = new MessageCreateParams
{
    Model = "claude-opus-5-6",
    MaxTokens = 64000,
    Messages = [new UserMessageParam { Content = "Write a haiku" }]
};

Message final = await client.Messages.CreateStreaming(parameters).Aggregate();
```